A project-tracking assistant connects to a tool server that needs a login, and its scripts read a key from an environment variable. The developer's stopgap is to paste both secrets into the first message. Claude Managed Agents (beta, header `managed-agents-2026-04-01`) has vaults, which hold credentials, and a session receives those credentials through the optional `vault_ids` array in the CreateSession request body.

```json
{
  "agent": "agent_abc123",
  "environment_id": "env_abc123",
  "vault_ids": ["vlt_abc123"]
}
```

Vault IDs look like `vlt_abc123`. The credentials supplied this way cover two things, MCP auth and environment variables, which matches both of the assistant's needs. In Python and TypeScript, a vault is made with `client.beta.vaults.create` and a credential with `client.beta.vaults.credentials.create`. The field belongs to the session request, so each session names its own vaults, and a session that needs no credentials can omit it.